**Auto-compact window in Claude Code's `/config`**

Auto-compact window is a row that Claude Code 2.1.334 (December 1, 2026) added to `/config`. It shows the size that the `/autocompact` command sets and lets you change it there. That release also moved auto-compact's per-model auto setting to near 400K on most current 1M models, with `-p` and SDK runs included. At release the new auto value was still rolling out, though it was already on for third-party providers and for sessions with telemetry off.